**Our chat UI disables the text box whenever the Claude Managed Agents session hits `requires_action`. Still necessary?**

Not for a session created with async tools, which let the agent keep working while tool calls run. Such a session accepts a `user.message` at `requires_action`, and a `system.message` can follow it in the same request. In Python:

```python
client.beta.sessions.events.send(session.id, events=[
    {"type": "user.message", "content": [{"type": "text", "text": "Status?"}]}
])
```

Don't promise users an instant reply. The agent might respond before or after the open calls end, might wait until one of its scripts gives output, or might never produce an `agent.message`. The pending calls also remain your job: except after some stops, the message neither answers nor cancels a call.